Between sets, gym members ask a Claude-powered kiosk how to adjust a machine, then walk off while the answer is still appearing. The developer's backlog lists "shorter outputs" as a low-priority cost item.

For this kiosk it belongs higher. Output tokens are a latency lever as well as a cost lever on the Claude API, because streamed tokens are directly perceived latency: the member waits while each one arrives. In latency-bound products, output-token prompting, meaning prompt wording that gets Claude to write less, rises in priority.

The developer should test such wording on the kiosk's eval and track output tokens, quality and median reply length. Shorter replies remain a tradeoff against reply quality, so the length change gets reported with the gain. One customer self-reported cutting output tokens by about 11% with quality flat or up, which is a practitioner report and not a benchmark measurement.